**Q: Our assets list the owning company under several spellings, and a few may name entities that are no longer active. Does the ip-legal portfolio skill catch either problem?**

Both fall under the ownership hygiene check in `/ip-legal:portfolio --audit`, from Anthropic's claude-for-legal repository. If an entity register is available, the audit flags any asset whose `owner` is not a currently active entity according to that register, because the asset may need recordal of an assignment. Separately, it surfaces owner name inconsistencies, meaning the same entity written under different name strings, so they can be cleaned up. The OWNERSHIP part of the output gives a count of assets with unrecognised owner strings and a list of the name inconsistencies.